After updating an old prototype from April 2025, Sam finds that the lines creating his cloud clients no longer match the library. The prototype talks to Claude through both Vertex and Bedrock, using class names copied from an early example.

The cause is a breaking change in the Anthropic Ruby SDK (anthropic-sdk-ruby). Version 0.1.0-beta.7, released on 2025-05-15, renamed both client classes:

```ruby
# Before 0.1.0-beta.7
Vertex::Client
Bedrock::Client

# From 0.1.0-beta.7
VertexClient
BedrockClient
```

Sam should search the project for `Vertex::Client` and replace it with `VertexClient`, then do the same for `Bedrock::Client` and `BedrockClient`. Any Ruby code written against a release earlier than 0.1.0-beta.7 needs this edit when it is upgraded.